Claude stopped answering in a catering company's kitchen-orders Slack channel. The developer searches the change history for the word "enabled" to learn whether somebody switched it off, and gets no hits.

The Claude Tag Activity Feed uses its own names for settings. A setting change on a channel or workspace records `ccr_agent_updated`, and its `updated_fields` list shows an `enabled` change as `slackbot_version`. An `instructions` change appears as `system_prompt_addendum`. `guest_policy` keeps its name.

```python
FEED_NAME = {
    "enabled": "slackbot_version",
    "instructions": "system_prompt_addendum",
    "guest_policy": "guest_policy",
}
```

With this Python lookup, the search term becomes `slackbot_version`. The match turns up whether the change came from claude.ai or from the Claude Tag API (beta, Claude Enterprise organizations only), provided the Compliance API was on at the time.